Conversation history on Claude Team and Enterprise plans

Claude Team and Enterprise plans, which fall under Anthropic's commercial products, keep the prompts a user sends and the conversations that result from them inside the product. They are maintained there so that the user can see their conversation history. A person who wants a chat gone from that visible history can delete it, although Anthropic also retains data in its backend systems.